**`slack_send_message_draft`**

`slack_send_message_draft` is the tool on Slack's own MCP server that saves a draft in the user's own Slack. With no policy entry for it, Claude uses it without asking in Claude Desktop on 3P 20.12914.0 or later, scheduled runs included. Sending a message follows the approval rules of any other tool. For a prompt before every draft, in every mode and in scheduled runs, set the tool to `"ask"`:

```json
"toolPolicy": {
  "slack_send_message_draft": "ask"
}
```

Setting `mcpWriteToolsAlwaysAllowEnabled` to `false` falls short, because that key adds no prompt in Auto mode.